Producers at a community radio station build playlists with an agent, and the status line has only two texts: "Working" and "Broken". Several producers abandoned jobs marked "Broken" that later carried on.

Claude Managed Agents separates these states into three events. `session.status_running` means that the session has started running and the agent is actively doing work. `session.error` reports that an error occurred during processing. `session.status_rescheduled` reports that the session is (re)scheduling after a retryable error and is ready to be picked up by the orchestration system.

A Python lookup keyed on each event's `type` gives every state its own text:

```python
STATUS_TEXT = {
    "session.status_running": "Building your playlist",
    "session.status_rescheduled": "Waiting to be picked up again",
    "session.error": "An error occurred",
}
```

With this table, a rescheduled session reads as a job that is waiting its turn, and a reported processing error is shown as one.